**Why the `tui` setting has no effect with a screen reader session in Claude Code**

If Claude Code prints scrolling text regardless of your `tui` setting, and earlier turns all remain searchable in the terminal's scrollback, that behavior matches screen reader mode. The opt-in mode skips fullscreen rendering, and past output stays reachable through terminal search or a screen reader's review commands. One case differs: a background session you attach to uses the alternate screen and lacks native scrollback. Leave it by pressing Left Arrow on an empty prompt, or Ctrl+Z when a dialog has focus.